**Do the Resumable Messages rules kick in automatically for every streaming call to Claude?**

They don't. Resumable Messages are in beta, and their recovery steps apply only when the Messages API request enables them. When it does, two situations get dedicated handling:

- **The stream reaches `max_tokens` or the server timeout.** It ends with a stop reason, and you can resume it if the `message_delta` event has a resumption token. In some cases the server timeout ends in a `timeout_error` instead.
- **The stream fails on a request that sent a resumption token.** Send that request again with the same token.

If your requests don't enable the beta, these two steps aren't part of your recovery logic.